# Decision guide: telling `ant apply` what kind of resource a file is

`ant apply` (`ant` CLI 1.30.0 or later) turns files into Claude API resources, so it has to decide each file's *kind*: agent, environment, memory store, deployment or vault. During a directory walk it tries three signals in order and stops at the first match.

| Order | Signal | Example |
|---|---|---|
| 1 | A top-level `type` field | `type: vault` |
| 2 | The directory that directly contains the file | `agents/`, `environments/`, `memory_stores/`, `deployments/`, `vaults/` |
| 3 | A file name that starts with the kind | `environment_staging.md` |

**If you can follow the conventional layout,** put each file directly in its kind's directory.

**If the file has to live somewhere else,** set a top-level `type` or begin the file name with the kind. The `type` field is checked first, so it decides ahead of both directory and name.

**If the file is a vault,** the name won't work. `ant apply` takes no kind from a name like `vault_staging.yaml`, since other tools call their secrets files `vault.yml`. Place the file in `vaults/` or add `type: vault`. Vault files also need CLI version 1.34.0 or later.

**If the file isn't a resource,** do nothing. READMEs, CI configuration and other files that match no rule are skipped in a walk such as `ant apply .`.

**If you name a file on the command line,** it is no longer skipped, and for a file that matches no rule the format settles the outcome:

- A Markdown file is treated as an agent.
- A YAML or JSON file is an error.

A `vault_staging.yaml` in the repository root with no `type` field shows both behaviors: a directory walk skips it, and naming it explicitly produces an error.